nCino Mortgage LO MCP is a plugin listed in the Claude marketplace on claude.com, under the tagline "Manage nCino Mortgage pipeline with Claude". It is aimed at loan officers, who can use it to manage their nCino mortgage pipeline directly from Claude. The letters MCP refer to the Model Context Protocol, the open protocol on which the plugin's listing says it is built. The listing names 22 tools, each with the prefix `ncino_mortgage_`.